`warn-sensitive-files` is a hookify example rule whose warning message is headed "Sensitive file detected". Hookify, a plugin in Anthropic's anthropics/claude-plugins-official repository, shows a rule's markdown body as its message when the rule matches. After stating "You're editing a file that may contain sensitive data:", this message lists four pieces of advice:

- Ensure credentials are not hardcoded
- Use environment variables for secrets
- Verify this file is in .gitignore
- Consider using a secrets manager